`Hook output does not start with {` is the text to search for in the Claude Code debug log when shell profile output may be breaking a hook's JSON. To produce the log, launch Claude Code with the debug flag and then trigger the hook:

```bash
claude --debug
```

The check matters because Claude Code reads such output as plain text unless the hook is async, ignoring the JSON, and a hook that exited 0 leaves no error in the transcript.